**My adapter is almost done. Do I need to precompute pass rates for every tag and split so that the hillclimb report's filters work?**

You can skip that work. The hillclimb renderer, which turns `state.json` (schema v2) into `report.html`, derives every aggregate in the UI from `examples[].results` at render time. The adapter's job is to supply the per-case results, and the totals follow from them. As a result, the `% (n/N)` figure on screen always agrees with the rows listed. That holds when a split filter or a tag filter is on as well: narrowing the view to the `test` split, for example, gives a figure that matches the `test` rows.